On-demand compaction carries beta status wherever it is offered. The feature has Claude summarize a conversation when the application sends the `compaction` parameter, using the beta identifier `compact-2026-09-04`. It is available in beta on:

- the Claude API
- Amazon Bedrock
- Claude Platform on AWS
- Claude Models on Google Cloud (Anthropic managed)
- Claude Models on Google Cloud (Google managed)
- Microsoft Foundry

On Amazon Bedrock's `bedrock-runtime`, it is reached through the InvokeModel API, with the beta sent in the request body.